**First deployment for me, sorry if this is basic. What's the term for making a Claude support chat pick up where the customer left off?**

The term is context retention. It means maintaining the conversation's context when a user navigates away and later returns, and it is important for continuity in conversations. Picture a customer who has been discussing insurance for a new car, opens another page, and comes back with a follow-up question. With context retained, the conversation carries on from the earlier exchange. Context retention is one of the characteristics that your chatbot's HTTP service could have, together with Server-Sent Events (SSE) and caching. If you stream responses, also save each full response so the returning customer can view it.